**Can I strip the delete scope off a key that's already in production?**

*Someone issued our Claude Compliance Access Key with `delete:compliance_user_data`, which we never use. I'd like to uncheck it and keep the same secret.*

There is no edit option for that. The scopes on a Compliance Access Key are immutable after creation, which rules out removing one as well as adding one. To change them, create a new key with the scopes you want, then delete the old key. The organization's primary owner or an organization owner creates a single-organization replacement on the API settings page in claude.ai. The new key has its own secret, displayed in full only once, so store it in your secrets manager and point the integration at it.